Creating the proxy and tunnel client containers again is the fallback for serving a new certificate on a Docker Compose install of a Claude Enterprise MCP tunnel. It applies while switching to a certificate authority (CA) that setup added, once `openssl verify` has printed `OK`. Normally you rerun `docker compose logs --since 1h mcp-proxy` from the deployment directory until `TLS certificate reloaded` shows with a time after setup ran. When that line is missing after 2 minutes, re-create those two containers instead of waiting longer.